**Q: If my MCP server sends a time-to-live with its tool list, I'm locked in until it runs out, right? I can't add a tool in the meantime?**

You can add it. In the Model Context Protocol proposal SEP-2549 (created 2026-04-09, status Final), `ttlMs`, the millisecond time-to-live on a result, is a freshness estimate and not a guarantee. A server MAY change the underlying list before the TTL expires.

One expectation comes with that. If your server has advertised the `listChanged` capability and changes the list early, it SHOULD send the corresponding notification, which for `tools/list` is `notifications/tools/list_changed`. SEP-2549 records the design as accepted, and the current MCP specification is authoritative for later changes.